Review now, finish now or come back later: those are the three paths open once a draft clinical trial protocol exists. Reviewing pauses the workflow while the user opens the section files in an artifact. Finishing executes Step 5 from `references/05-concatenate-protocol.md`, which joins the section files, and then shows the Final Summary. Leaving keeps the sections saved, with Step 5 available to resume at any time. The clinical-trial-protocol-skill in the anthropics/life-sciences repository presents these as options 1, 2 and 3 of its Protocol Completion Menu.